Copying a working line and changing one word seemed enough. On a pharmacy's restock-notification service, a developer duplicated the call that adds a Slack login, renamed `create` to `update`, and left `vault.id()` as the first argument.

The two credential calls for Claude Managed Agents vaults, which store MCP server logins, place the vault ID differently in the Anthropic Java SDK's beta client. `credentials().create` takes it as the first positional argument. `credentials().update` uses that position for the credential's ID and reads the vault ID from the params builder.

```java
var credential = client.beta().vaults().credentials()
    .create(vault.id(), createParams);

client.beta().vaults().credentials().update(credential.id(),
    CredentialUpdateParams.builder()
        .vaultId(vault.id())
        .auth(newAuth)
        .build());
```

In this snippet `createParams` is a `CredentialCreateParams` and `newAuth` is a `BetaManagedAgentsMcpOAuthUpdateParams`. The fix is to pass `credential.id()` first and move the vault ID into `.vaultId(...)`.